Olu's library-loans widget connects to Claude without trouble, and his handlers fire, yet nothing shows under the tool call. His page starts as an empty container, and his code reports its measured size right at startup.

The widget is an MCP App, an interface that Claude loads in an iframe for an MCP tool call, and it needs a non-zero height to be visible. Zero height can occur in two situations that both match Olu's code: the app's container has no content yet, or the app has reported a height of zero with this call:

```javascript
sendSizeChanged({ width, height: 0 })
```

Olu should check that his root element has explicit dimensions or content that gives it height, and that he isn't passing `height: 0` to `sendSizeChanged`.